An SDK for the Model Context Protocol (MCP) can keep shipping a feature after the specification has deleted it, in releases that still support an earlier revision where that feature was Active or Deprecated. To learn how long the feature will last in such releases, look at the SDK's revision-support policy, since the timeline belongs to the SDK. This allowance is part of SEP-2596, the feature lifecycle and deprecation policy created on 2026-04-17.